Amara is tidying an HTTP client for a travel-booking service that checks prompt sizes against Claude on four clouds. Each cloud has its own copy-pasted header list, and she wants to know which lines can move into a shared default.

Two can. The curl requests to Claude's beta count_tokens endpoint for Amazon Bedrock, Claude Platform on AWS, Google Cloud (Anthropic managed) and Microsoft Foundry all send the same pair:

```bash
-H 'Content-Type: application/json' \
-H 'anthropic-version: 2026-10-21'
```

Authentication stays per platform: AWS SigV4 signing for the two AWS routes, an `Authorization: Bearer` token from `gcloud` for Google Cloud (Anthropic managed), and `api-key` for Microsoft Foundry. If she later adds Google Cloud (Google managed), its example request differs, placing `"anthropic_version": "2026-10-21"` in the JSON body and sending no `anthropic-version` header.